**Who holds the rights, and which terms govern use of Claude Code**

Two questions come up about the legal status of Claude Code's documentation: which entity holds the copyright, and what conditions attach to use. The entity is Anthropic PBC, which reserves all rights. As for conditions, use falls under the applicable Anthropic Terms of Service. Which terms apply to Claude Code depends on the user: Free, Pro, Max, and Ultra users are under the Consumer Terms of Service, while Team, Enterprise, and Claude API users are under the Commercial Terms of Service. The rights holder and the link to the terms are both stated in the documentation's copyright notice.